Customers of a regional bike-share service need to tap a help article inside the support chat and have it open. Lucia, the only engineer on the app, finds a ready-made approach in Zoom's sample code: a command that carries a JSON payload to launch the link. She wants to know whether she should copy it into new code.

That command is `openURL`, and the virtual-agent skill in the partner-built Zoom plugin lists its JSON payload among the deprecated or legacy patterns for Zoom Virtual Agent integrations. The skill's evidence is the samples themselves: the payload is marked deprecated in 2024 sample code comments.

Lucia leaves the `openURL` payload out of her new code. The same skill names preferred replacements, which are DOM anchor links with `target="_blank"`, `window.open()` in a JavaScript context, and native URL interception in WebView delegates.